**Granted: a grant-discovery plugin for Claude**

Granted is a plugin in the Claude marketplace, listed at claude.com/marketplace/plugins/granted, that a user can add to Claude in order to find grant funding. Its listing carries the tagline "Discover every grant opportunity in existence."

The listing describes the plugin's main function as natural-language search. A user describes in ordinary words the funding they are looking for, and Granted, by its own account, searches virtually every grant opportunity in existence. Three kinds of funder fall within that scope: the federal government, state governments and private foundations.

Granted's listing distinguishes the plugin from other grant databases by the breadth of its coverage. It says that most databases cover the big programs, and that Granted also surfaces what it calls the long tail, meaning the smaller and less visible opportunities beyond those big programs. Three examples are given:

- niche state grants
- small family foundations
- hyper-local opportunities

The listing's explanation for why nonprofits never find these opportunities is that no single database indexes them all. The breadth of search and the long-tail coverage are both claims made in Granted's own marketplace listing.